**Checks to make before connecting a customer's storage**

Has the customer been onboarded, and has Anthropic approved their user profile? Do you hold the Organization Admin role? Have you checked your organization's access to Enterprise Frontier Safeguards (EFS), and, if the customer's key is to be registered, to customer-managed keys as well? Each of these questions needs a yes before you begin on Claude Platform, because together they are the role, approval and access prerequisites for setting up a customer's own EFS bucket.